**Q: How do I know I've got effort dialed in correctly?**

Look at two things after Claude responds in Chat or Cowork. First, the task should be completed successfully in one turn or a few, without many follow-ups from you. Second, Claude's response time should feel proportional to the task.

When both hold, the effort setting, which determines how thoroughly Claude works before answering, fits the job. For contrast, missed instructions or unfinished long work point to too little effort, while extra verbosity without better quality or scope growing past your request points to too much.